**How can I see all my matters at once in the commercial-legal plugin?**

Run `/commercial-legal:matter-workspace list`. This subcommand belongs to the matter-workspace skill of the commercial-legal plugin, in Anthropic's GitHub repository anthropics/claude-for-legal. A matter workspace is a folder that keeps one client's or engagement's context apart from the others. The skill enumerates `matters/*/matter.md`, reads each file's front-matter or first few lines to extract the status, and prints a table with these columns:

```
| Slug | Client | Matter type | Status | Opened | Active |
|---|---|---|---|---|---|
```

An asterisk (`*`) marks whichever matter is currently active. If any closed matters exist in `_archived/*`, they are shown under a separate "Archived" heading instead of being mixed in with the open ones.